Packet loss above 5% and a frame rate under 15 fps are the two conditions that trigger alerts in a quality-monitoring example from the Zoom plugin's Meeting SDK Linux guide. Packet loss is read as `packet_loss_percent`, alongside jitter, from `GetAudioStatistics()`. Frame rate and width come from `GetVideoStatistics()`, and both pointers are checked for null before any field is read:

```cpp
auto* video_stats = meeting_info->GetVideoStatistics();
if (video_stats) {
    int fps = video_stats->fps;
    int resolution_width = video_stats->width;

    if (fps < 15) {
        alert("Low FPS: " + std::to_string(fps));
    }
}
```

These thresholds belong to the guide's Monitoring & Quality Bot.